**Renamed response fields in the Admin API and the Claude Enterprise Analytics API**

With API version `2026-10-21` of the Claude API, responses from the Admin API and the Claude Enterprise Analytics API stop including the old names of fields that were renamed. Code that reads those fields has to use the new names.

Three renames concern RBAC resources in the Admin API. When you create, list, retrieve or update an RBAC group, the response carries `role_ids` where it used to carry `roles`. RBAC group members have `rbac_group_id` in place of `group_id` when listed or added, and so does the response to removing a member. RBAC roles, whether listed or retrieved, report `display_name` instead of `name`.

Rate limits change shape slightly. Listing organization or workspace rate limits, or setting a workspace's rate limits, returns `group.type` where `group_type` used to be.

API keys undergo the largest change, because the values differ along with the name. List, retrieve and update responses drop `workspace_id` and provide `scope`. For a key scoped to a workspace, the default workspace included, `scope.workspace_id` holds the real ID of that workspace. For a key scoped to the organization, `scope` is `{"type": "organization"}` and contains no `workspace_id`.

The Claude Enterprise Analytics API has two renames. Per-user usage and cost reports give the address in `actor.email_address` rather than `actor.email`, and activity summaries arrive under `data` rather than `summaries`.

Two old names survive on the request side. The rate-limit list endpoints still take the `group_type` query parameter, and the API key list endpoint still takes the `workspace_id` filter. A search-and-replace across a codebase therefore has to separate places that read a response from places that build a query.